Priya leads support for a team that ships an app running inside the Zoom client. Bug reports keep arriving, and she wants a short checklist her junior staff can run before escalating anything.

The Zoom plugin's zoom-apps-sdk skill (in anthropics/knowledge-work-plugins) makes a claim she can build on: 90% of Zoom Apps issues are the domain allowlist, the global variable conflict, or missing capabilities. That figure is the skill's own.

Her checklist can follow those three causes. First, confirm that the app's domains are on the allowlist in the Zoom Marketplace, since a missing domain yields a blank panel. Second, look for `let zoomSdk = ...`, which clashes with the global `window.zoomSdk` that the CDN script defines. Third, confirm that `config()` lists every capability the app uses. The skill's diagnostic table is `troubleshooting/common-issues.md`.